The `ncr-writeup` skill, which writes nonconformance reports in Anthropic's Claude for Manufacturing plugin, has a rule for the case where two revisions of the print (the part's drawing) are in circulation. It records both revisions and says which one the part was built to. The skill's instructions add that this situation "is often the finding rather than a nuisance."